Two developers of a public-library reading recommender disagree during code review. One claims that the newer dated web search tool can never be used with Zero Data Retention (ZDR), and that the only route is reverting to the 2025 version. The other suspects that a setting exists.

The second developer is right. The `_20260209` and later web search and web fetch tools in the Claude API are not ZDR-eligible by default, since their dynamic filtering uses code execution internally. One field turns that filtering off:

```json
{
  "type": "web_search_20260209",
  "name": "web_search",
  "allowed_callers": ["direct"]
}
```

With `allowed_callers` limited to `"direct"`, only direct calls from Claude are permitted and the internal code execution step is bypassed. That is the configuration for using these versions with ZDR, and the cost is losing dynamic filtering. For web fetch, site publishers might still retain parameters passed in fetched URLs.